Cox regression is what Anthropic's clinical-trial-protocol skill, found in the anthropics/healthcare repository, prescribes when the primary efficacy endpoint is time-to-event. The model is:

`h(t) = h0(t) × exp(Treatment + [Covariates])`

Results include the hazard ratio with a 95% confidence interval, the p-value, Kaplan-Meier curves, a log-rank test and the median time-to-event. The skill also has the proportional hazards assumption checked using Schoenfeld residuals.